**What should the key policy condition look like when a customer on AWS makes their own key for our EFS setup? I was going to have them scope it to their workspace.**

Don't scope it that way. For a customer-held AWS KMS key under Enterprise Frontier Safeguards (EFS) on Claude Platform, the customer follows Anthropic's AWS KMS key guide but doesn't limit the key to specific workspaces. They also replace the key policy's `StringEquals` block with this:

```json
"StringEquals": {
  "kms:EncryptionContext:anthropic:org_uuid": ["<ORGANIZATION_UUID>"],
  "kms:EncryptionContext:anthropic:user_profile_id": ["<USER_PROFILE_ID>"]
}
```

`<ORGANIZATION_UUID>` stands for the organization that carries your customers' traffic, without the `org_` prefix, and `<USER_PROFILE_ID>` is that customer's user profile ID. You fill in both before sending the instructions. Once the key exists, the customer returns its ARN to you.